A maintainer of a small open-source library has installed Anthropic's code-review plugin and wants to read the exact instructions Claude follows when it checks a pull request. She has found the README but wants the file that defines the behavior.

The `/code-review` command is defined in `plugins/code-review/commands/code-review.md` in the GitHub repository anthropics/claude-plugins-official. The file opens with frontmatter, a block of settings between `---` lines. Two of those settings read:

```yaml
description: Code review a pull request
disable-model-invocation: false
```

The description of `/code-review` is therefore "Code review a pull request", and `disable-model-invocation` is set to `false`. Below the frontmatter, the same Markdown file begins with the instruction "Provide a code review for the given pull request." and then lists nine numbered steps that Claude is told to follow precisely.